A food truck operator knows that a card sale does not land in his account the same day, and he wants a forecast that accounts for the wait. He takes payments through Square and Stripe.

For PayPal, Stripe and Square, the cash-flow-snapshot skill in Anthropic's Small Business plugin pulls settlement history: the transaction date, the amount and the settlement date. From these it works out the settlement lag, which is the time from transaction date to payout date. That lag is used to compute each source's average payment delay and the variance of that delay. Because the calculation is per source, his Square history and his Stripe history each yield their own average and variance.